**How to tell whether Claude Desktop uses the Salesforce beta**

An admin who is unsure which Salesforce server Claude Desktop talks to can check one value: the URL in the organization's managed MCP server entry for Salesforce. Current setups use a URL whose last segment is `headless`, either `https://api.salesforce.com/platform/mcp/v1/platform/headless` or, for a sandbox org, `https://api.salesforce.com/platform/mcp/v1/sandbox/platform/headless`. A URL finishing with `headless-360` identifies Salesforce's beta instead, and that setup needs to move before the beta server's retirement on March 8, 2027.